### Sending `/context` as a prompt from the TypeScript Agent SDK

Calling `getContextUsage()` isn't the only route to context usage in the TypeScript Agent SDK: an application can also send the `/context` command as its prompt. The result then arrives in an assistant message, and from Agent SDK v0.3.232 onward Claude Code attaches a payload to that message. The payload's type is `SDKContextUsage`, and the application reads it from the message's `context_usage` field.